Claims that cannot be traced to evidence get flagged during a Claude Science session, with each finding shown inline at the sentence in question so the agent can correct it before it finishes. The check happens by default in every session and can be started by hand at any time. It is performed by a second agent that follows the transcript alongside the primary one, which Anthropic calls the background reviewer.